**Questions a design reviewer may ask about Binder Gauntlet developability numbers**

The answers below follow the back-tests page (`backtests.md`) of Binder Gauntlet, a guide to de novo miniprotein binder design in Anthropic's anthropics/life-sciences repository. That page computes descriptors for 24 public reference proteins, sixteen of them marketed or clinical-stage.

*The designs have few liabilities and balanced charge. Are they more developable than existing drugs?*
That does not follow. De novo designs look clean on those counts partly by construction. The cleanliness is real, but the page says it is not "more developable than anakinra", and no validated computational rule set for de novo miniprotein developability exists.

*Can good descriptors replace assays?*
They cannot. Expression, solubility, stability, aggregation and protease resistance are measured properties. A descriptor can raise a flag on them but cannot clear the risk.

*Were the descriptors checked against laboratory results?*
No calibration against measured expression or solubility was done. Proteinbase is one of the public datasets of laboratory-tested de novo designs, and a customer entitled to use such a dataset could build a calibration, checking the dataset's terms for that use first.

*A design has an instability index over 40. Should it be dropped?*
The page advises against acting on that index. Among the sixteen marketed or clinical references, which range from 11.5 to 65.1, ten lie above the textbook cut-off of 40. It is shown only because reviewers ask for it.

*Does the comparison address immunogenicity?*
It does not. The computable portion, T-cell epitope content and aggregation, was not computed. The decisive factors, namely impurities, route, target biology and pre-existing antibodies, are not computable.